Users of a browser-based coding helper sit watching the screen while an agent edits their files, and the product's developer wants speed. The helper is built on Claude Managed Agents, with an agent (the saved configuration of model, system prompt and tools) whose `model` is the bare string `"claude-opus-5-5"`. She has looked for a speed switch among the agent's top-level fields and found none.

The feature is fast mode, and it is set with `speed` inside the `model` object. The bare string has to become an object so that it can carry the extra field:

```json
{
  "name": "Coding helper",
  "model": {"id": "claude-opus-5-5", "speed": "fast"}
}
```

Fast mode applies only on a model that has it, so she should confirm that condition before reusing `"speed": "fast"` with another model ID. This is the same object form of `model` that carries the `effort` level.